`ncr-writeup` performs step 1 of the `supplier-escape-to-alternate-source` chain in Anthropic's Claude for Manufacturing plugin. It writes the nonconformance against its requirement, scopes the suspect quantity and places every part across the five containment locations. If containment finds parts at or past a customer, the escape notification is drafted automatically against its contractual clock.